**Correcting a misreading: "HIPAA eligible" does not cover the whole strict tool request**

*The mistaken belief.* Strict tool use on the Claude API is HIPAA eligible, so protected health information (PHI) may be placed anywhere in the request, tool definitions included.

*What is true.* Strict tool use, which a developer enables with `strict: true` on a tool definition to make Claude's tool inputs follow a JSON Schema, is indeed HIPAA eligible. The eligibility comes with a firm condition: PHI must not be included in tool schema definitions.

*Why the condition exists.* A strict request has two parts that the API handles separately. One is message content, meaning the prompts sent to Claude and the responses that come back. The other is each tool's `input_schema`, which the API compiles and caches apart from the message content. Those cached schemas do not receive the PHI protections that prompts and responses receive, so PHI written into a schema would sit outside those protections.

*How to tell whether a request is affected.* Read the tool definitions without the messages. If any text in an `input_schema` is PHI, the request breaks the condition, however well the schema works for validation.

*The fix.* Remove the PHI from the schema, and let the schema describe only the shape of the tool's arguments. PHI should appear only in message content, where HIPAA safeguards protect it. An application that handles no PHI has nothing to relocate under this rule.